**Runbook: launch-week traffic with a Priority Tier commitment on Claude Opus 4.8**

This runbook applies to a team that calls the Claude API's Messages API from the Python SDK and holds an existing commitment for Priority Tier, the legacy service tier whose requests are prioritized over all others. New commitments are not sold.

**1. Write down both rates.** Committed capacity consists of two separate numbers: input tokens per minute and output tokens per minute. Compare the launch forecast with each of them.

**2. Move rehearsal traffic off the commitment.** Load tests should not consume capacity that customers need. Setting `service_tier` to `"standard_only"` restricts a request to standard capacity:

```python
import anthropic

client = anthropic.Anthropic()

def send(prompt, rehearsal):
    message = client.messages.create(
        model="claude-opus-4-8",
        max_tokens=1024,
        messages=[{"role": "user", "content": prompt}],
        service_tier="standard_only" if rehearsal else "auto",
    )
    print(message.usage.service_tier)
    return message
```

Customer requests use `"auto"`, the default, which takes Priority Tier capacity when it is available. The printed `usage.service_tier` value shows the tier that was assigned.

**3. Leave overflow alone.** If a spike passes the committed capacity, the excess requests fall back to standard tier automatically, and nobody on call has to change a setting. Watch the regular rate limits as well, because Priority Tier requests also draw on them and are declined if serving them would exceed those limits.

**4. Set expectations with the launch team.** Priority Tier targets 99.5 percent uptime and runs on prioritized computational resources. Requests that overflow, along with the rehearsal calls, get the standard tier's best-effort availability instead.